**Q: I have a big pile of prompts to run through Claude every night from a Java job. Nobody is waiting on the answers. Is there a cheaper way than calling the Messages API one request at a time?**

Yes, use the Message Batches API. You submit a group of Messages API requests to `POST /v1/messages/batches`, and they are processed asynchronously at 50% of standard prices. Asynchronous means that you don't get Claude's reply in the same call. You create the batch, check on it later, and fetch the results once processing has ended. A nightly job with no user waiting is a good fit for that trade. In the Anthropic Java SDK, the operations are under `client.messages().batches()`.